**`cobrowse.on()` and the five Zoom Cobrowse SDK events**

`cobrowse.on('<eventName>', callback)` subscribes a callback to an event of the Zoom Cobrowse SDK, with `cobrowse` being the object created by `new ZoomCobrowse(config)`. Five event names are documented in the Cobrowse SDK API reference of the partner-built Zoom plugin in Anthropic's `knowledge-work-plugins` repository: `sessionStarted`, `agentJoined`, `agentLeft`, `sessionEnded` and `error`. A subscription to one of them reads:

```javascript
cobrowse.on('agentLeft', (agent) => {
  // Agent disconnected
});
```